**Availability of mid-conversation system messages**

Mid-conversation system messages, `role: "system"` entries added inside `messages`, are accepted only by certain platforms and Claude models. On the platforms that accept them, every model with preserved thinking is included. An application that switches to a model that takes no system messages needs another place for a reminder, and that place is a text block in the user message.